The trade show is over, and the engineer who ran a booth demo of a 3D-print advisor wants the cluster clean again. Muscle memory says `helm uninstall`. For `cma-sandboxes`, the Helm chart that gives each Claude Managed Agents (beta) session its own pod, that command by itself is the wrong move.

It deletes the chart's network policies but doesn't touch the sessions' sandboxes. Any sandbox left from a visitor's demo would keep running with those policies gone.

Removal has to start earlier. Stop the dispatcher, the component that claims work and starts pods, and delete the sandboxes before uninstalling the chart. The exact order is given in the Removal section of the chart's install guide, found in the `anthropics/anthropic-cli` GitHub repository, and the engineer should follow it step by step.